When TRES Finance and DeBank price a token differently, valuing the TRES column with TRES `fiatValue` and the DeBank column with DeBank's price creates misleading fiat deltas, even where the token amounts agree. Pricing both columns at DeBank's token price avoids this: matching amounts show a $0 difference, and a nonzero figure is the real USD worth of the gap in amounts. That single-price rule is marked critical in `tres-asset-balance-validation`, a skill of the TRES Finance plugin for Claude Code.